**Local session (Anthropic Compliance API)**

A local session, in Anthropic's Compliance API, is a session that a user ran on their own computer in a Claude app while signed in with their organization account. Two response objects in the API describe one: `LocalRetrieveResponse` and `LocalListResponse`. Each carries that same definition. The endpoints that deal with these sessions sit under the path `/v1/compliance/apps/sessions/local`.